**`TUNNEL_TOKEN` and the container that reads it**

`TUNNEL_TOKEN` passes the tunnel token from the environment to the `cloudflared` container in the programmatic-access Docker Compose stack for MCP tunnels, a Claude Platform research preview. That container runs the tunnel with `--no-autoupdate` and a `--url` of `http://localhost:8080`. The address leads to the proxy because the `network_mode` line makes `cloudflared` share the network namespace of the `mcp-proxy` service.

```yaml
cloudflared:
  command: tunnel --no-autoupdate run --url http://localhost:8080
  environment:
    - TUNNEL_TOKEN
  network_mode: "service:mcp-proxy"
```